# How to ask Claude a question about a slide deck PDF (Claude API, Python SDK)

A multi-page slide deck can go to Claude in one request as a PDF. Open the file in binary mode, encode the bytes as base64, and build a user message with two content blocks: a `document` block that carries the PDF, followed by a `text` block that carries the question.

```python
import base64
from anthropic import Anthropic

client = Anthropic()
MODEL_NAME = "claude-sonnet-5-5"

with open("./documents/twilio_q4_2023.pdf", "rb") as pdf_file:
    base64_string = base64.b64encode(pdf_file.read()).decode("utf-8")

question = "What was Twilio y/y revenue growth for fiscal year 2023?"
content = [
    {
        "type": "document",
        "source": {"type": "base64", "media_type": "application/pdf", "data": base64_string},
    },
    {"type": "text", "text": question},
]
messages = [{"role": "user", "content": content}]
response = client.messages.create(model=MODEL_NAME, max_tokens=8192, messages=messages)
print("".join(block.text for block in response.content if block.type == "text"))
```

Claude, here `claude-sonnet-5-5`, processes both the text and the visual elements of the document. In the Claude Cookbook recipe "Working with charts, graphs, and slide decks" (published March 3, 2024), the sample answer to this question is 9%, which Claude located in the deck's "Total Company Results Highlights".

The recipe calls this direct approach a great way to get started and says that it gives the best performance for some use cases. Check two limitations before relying on it:

1. **Page count.** The recipe states that one request can include only 100 pages in total, counted across every PDF provided in that request. It adds that the limit is intended to increase over time.
2. **RAG.** If the slide content feeds retrieval-augmented generation (RAG), where content is embedded and retrieved, putting multimodal PDFs into the embeddings can cause problems.